**Name rules for `telemetry.resource_attributes` labels**

`telemetry.resource_attributes`, the Claude apps gateway setting in `gateway.yaml` that adds fixed OpenTelemetry labels to session telemetry, rejects reserved names regardless of letter case. Reserved are all names beginning with `user.`, `enduser.`, or `identity.`, along with `service.name`, `service.version`, `claude.deployment_mode`, `host.arch`, `os.type`, `os.version`, and `wsl.version`. A label that breaks a rule stops the gateway from starting, and the startup error identifies that label. Names such as `service.namespace` and `deployment.environment.name` are allowed.